**Q: I want a Claude Managed Agents session to spend twenty bucks at most. Do I just write 20 in the budget, and what happens at the limit?**

Writing 20 would cap the session at twenty cents. The `budget` amount in Claude Managed Agents (beta) is expressed in cents: "500" is $5, so twenty dollars is "2000". You set `budget` at session create, and it acts as a hard cap on that session's spend.

Reaching the cap pauses the session with `budget_reached`. It stays paused until you act, and there are two ways to resume it: change the budget, or remove it. Scheduled deployments, which run an agent on a recurring schedule, have their own deployment budgets.